**`limit` in a tool search call**

`limit` is an optional integer that Claude can include in the input of a call to the Claude API's tool search tool, which is available on Claude 4.5 and later models. It caps how many matching tools the search returns. Valid values run from 1 to 10,000, and the default is 5. This regex search input raises the cap to ten:

```json
{ "pattern": "weather", "limit": 10 }
```